`claude-opus-4-5` is the Claude API alias for Claude Opus 4.5. The full model ID on the Claude API adds a date suffix, so the two strings look like this:

```
claude-opus-4-5-20251101
claude-opus-4-5
```

The first line is the model ID and the second line is the alias. Both name a deprecated model: Claude Opus 4.5 still works, is no longer recommended, and retires on January 22, 2027.